**I just reconnected my connector on claude.ai, went back to my DM thread with Claude in Slack, and it still can't use it. Do I just need to wait longer?**

Waiting won't help in that thread. A Claude Tag session loads its connectors at the moment it starts, so DM threads you already have open keep their original set and never see the change. After connecting or reconnecting a connector on claude.ai, send Claude a new top-level direct message in Slack rather than replying in the old thread. That new session loads the connectors as they stand now.